Planning capacity for a Claude API workload became a matter of two token figures on November 20, 2024: how many tokens go in each minute and how many come out. Until that date a tokens per minute limit applied. Anthropic swapped it for new input and output tokens per minute limits in an update to the rate limits of the Messages API.